A team lead, Gareth, wants to separate two piles among the hand-checked security items on his Claude organization: those that someone marked as done, and those where someone chose to live with the risk. At the moment he asks colleagues one at a time.

The Compliance API endpoint `GET /v1/compliance/organizations/{organization_id}/security_posture` records the difference. A manual control is one that only a person can check, and an attestation is a person's recorded sign-off on it. The control's `status` is `attested_completed` when it was attested as Completed and `attested_accepted_risk` when it was attested as Accepted risk. Both values mean that the attestation is in effect.

Gareth should sort by `status`, because the `passed` rating includes controls with an accepted risk in effect. The endpoint has no filter and returns 400 for any query parameter, so this Python line filters the parsed response:

```python
accepted = [c for c in posture["controls"] if c["status"] == "attested_accepted_risk"]
```